Two questions settle where to begin tuning Claude Sonnet 5.5. Is the work agentic, meaning coding or multistep tool use? Then clearly specified tasks suit `medium`, while harder or longer ones call for `high`. Is someone waiting on the response, as in chat? Then `medium` or `low` fits, since higher levels delay the reply's start. When both answers are no, stay with `high`, which the Claude API uses by default. The setting being chosen is effort, the main control over the model's thinking, and it can be raised whenever quality falls short.